**Q: I figured a prompt covering all of frontend design would run to thousands of tokens. Isn't Anthropic's all-in-one version huge?**

It is small: about 400 tokens. Anthropic describes its general-purpose prompt `<frontend_aesthetics>`, presented in "Improving frontend design through Skills" on November 12, 2025, as compact enough to load without bloating context, even when loaded as a skill (an on-demand document of instructions). Anthropic says it dramatically improves frontend output across typography, color, motion and backgrounds. The prompt opens by naming the problem to the model. It says the model tends to converge toward generic, "on distribution" outputs, that in frontend design this creates what users call the "AI slop" aesthetic, and it asks for creative, distinctive frontends that surprise and delight.